**Q: When a T-Mobile customer hits a software bug, how does the AI investigation actually run, and who signs off on the fix?**

A: T-Mobile uses MIRA, its AI-powered system for investigating customer issues. As Anthropic's December 17, 2026 article described it, MIRA's agents are powered by Claude and work through a sequence: they search T-Mobile's systems and code for the root cause, find the error, and write a proposed fix. The agents then send that fix to the developer who owns the code in question. Sign-off stays with a person, because an engineer reviews and approves the fix before it ships.